**Q: The Ruby MCP client tutorial uses a token limit of 10000. My chatbot's answers are a paragraph at most, and `max_tokens` just limits the reply, so isn't that overkill?**

`max_tokens` covers more than the reply. The Ruby Model Context Protocol (MCP) client tutorial uses `claude-haiku-5-5`, which thinks adaptively unless told otherwise, and `max_tokens` caps the thinking plus the reply together. The value is generous so that there is room for both. The tutorial's `MCPClient` class defines these constants:

```ruby
ANTHROPIC_MODEL = "claude-haiku-5-5"
MAX_TOKENS = 10000
MAX_TOOL_TURNS = 10
```

`MAX_TOOL_TURNS` is a separate limit: it stops the tool-calling loop after 10 turns. If you lower `MAX_TOKENS`, size it for `claude-haiku-5-5`'s thinking as well as the visible answer.